A security engineer at a health-tech company has enabled Claude in only three approved Slack channels, yet it surfaces a message from a public channel it was never added to. This is expected for Claude Tag, Claude's Slack presence. From the channels it works in, it can keyword-search public channels across the workspace, the same search any workspace member has. It can't search from a channel with guests or from a Slack Connect channel, one shared with another company. A channel allowlist therefore keeps protected health information (PHI) out of its reach only if workspace policy already keeps PHI out of public channels. If the engineer can't rely on that policy, the recommended move is to pair Claude Tag with a separate Slack workspace that has no PHI.